# Annotated configuration: colors, motion, and a bell in Claude Code

Dana is colorblind, finds animation distracting, and often looks away from the terminal while Claude works. She doesn't use a screen reader, so she leaves Claude Code's screen reader mode off and puts three keys in her Claude Code settings:

```json
{
  "theme": "dark-daltonized",
  "prefersReducedMotion": true,
  "preferredNotifChannel": "terminal_bell"
}
```

**`theme`** determines the colors of the interface. Two of its values are colorblind-friendly: `dark-daltonized` and `light-daltonized`. Editing the setting is not the only way to choose, since the `/theme` command also lets her pick a theme from within Claude Code.

**`prefersReducedMotion`** addresses movement. With the value `true`, Claude Code shows fewer spinners, shimmer effects, and other animations, or none at all.

**`preferredNotifChannel`** gives her an audible cue. With the value `"terminal_bell"`, a terminal bell rings when Claude is waiting on her. This option describes behavior outside screen reader mode, which matches her setup.

Screen reader mode would be the wrong tool for these needs. It replaces the visual terminal interface with plain, linear text meant for VoiceOver or NVDA, whereas Dana wants to keep the visual interface and adjust it. The same reasoning covers people who rely on a screen magnifier instead of a screen reader. Their option is an environment variable, `CLAUDE_CODE_ACCESSIBILITY`, set to `1`, and not a key like the three shown above.